**Q: I was going to generate an API key from my own account in our data warehouse and hand it to Claude Tag. Any problem with that?**

Create it from Claude's account instead. For tools other than GitHub, Claude Tag works through its own account, so you sign in to the tool as Claude and create the credential there. Which credential to create is named in the Claude Tag connection guide for that tool; it is usually an API key or a personal access token from the tool's settings. Copy it, because you paste it in when adding the connector.

Since the credential belongs to Claude's account, Claude's actions show up in the tool's audit log under Claude's name.